Twelve product lines and ten sales regions seemed like a modest selection to a developer at a bicycle manufacturer. Her Claude cost query filters on both labels at once, and neither list reaches 20 entries, yet the response is a `400` error.

The labels are project tags, and the Usage and Cost Analytics API caps how many tag values one request can filter by. The cap is 20 in total, and her two lists come to 22. Reports by project and project tag are in beta under the header `analytics-usage-cost-2026-08-24`.

She fixes it by sending fewer values in each request. One request could carry six product lines with the ten regions, and a second could carry the other six with the same regions. Each then filters by 16 values.